**I'm writing a local MCP server for our org plugin and was going to have it write its cache and logs next to its own files. Any reason not to?**

Yes, write them elsewhere. A local MCP server in a plugin from Claude Desktop on 3P's system-wide `org-plugins/` directory runs as the user, while that directory should be modifiable only by administrators. Have the server keep caches and logs outside `org-plugins/`, for example in the user's home folder.

There's a second reason if you package the server as a desktop extension, a `.mcpb` or `.dxt` file (supported in Claude Desktop 20.10192.0 or later). Claude Desktop unpacks the file again after each launch, so the server loses whatever it saved in its own folder.